# Who removes expired Sealed Safety Data: Amazon S3 or Google Cloud Storage

With Enterprise Frontier Safeguards (EFS, in beta), customer-owned storage holds Sealed Safety Data: prompts, responses, and model reasoning encrypted in Anthropic's format. When you plan that storage, work out which party deletes old data, because the answer depends on the bucket type.

**If you use Claude Platform with an Amazon S3 bucket.** Anthropic does the deleting. The retention period on Claude Platform is up to 28 days after you send the request, and Anthropic removes an object from your bucket once everything inside that object has passed that period. You don't set up any cleanup. Expect exceptions, however: old versions and some objects stay longer in the bucket.

**If you use a Google Cloud Storage bucket.** The bucket's own lifecycle rules do the work. They delete each object of Sealed Safety Data after it's 28 days old, and they permanently remove it at least a day later.

| Question | Amazon S3, on Claude Platform | Google Cloud Storage |
| --- | --- | --- |
| What deletes the object? | Anthropic | The bucket's lifecycle rules |
| What triggers deletion? | All of the object's contents are past the retention period | The object is 28 days old |
| What lingers? | Old versions and some objects | The deleted object, until permanent removal at least a day later |

The S3 column applies to Claude Platform only, so read it with that condition attached. In both columns, something can remain in the bucket after day 28, for a different reason in each case.